**Q: I'm new to this and just started using Lyrenth to read web pages with Claude. How can I tell how much of my allowance is left and when it starts over?**

Use the plugin's `check_usage` tool. Lyrenth tracks usage in credits, and `check_usage` reports four things about your account: your plan tier, the credits you have used, the credits you have remaining, and the reset date. The credits remaining figure answers how much is left, and the reset date answers when it starts over. It is one of the three tools in the Lyrenth plugin on the Claude marketplace. The other two, `read_url` and `read_urls`, do the actual reading of pages.